**I'm filling in a field-by-field sheet for an organization webhook endpoint. Which rows get "our key"?**

Three rows at most: name, description, and signing secret. Organization webhooks are in beta on Claude Platform, and a customer-managed encryption key (CMEK) encrypts those three fields only if your organization's Default Workspace uses a key. Check that condition first, because without it none of the rows qualify. Mark the endpoint URL and the event types as encrypted with Anthropic's key. The same label goes on anything else in the endpoint record, since every field other than the name, description, and signing secret stays under Anthropic's key whether or not the Default Workspace has one.